A standard-speed fallback for Claude fast mode takes three steps. First, set `max_retries` (the Python SDK name) to `0` on the initial request with `speed: "fast"`, so a rate limit error surfaces immediately with no automatic retries. Second, catch that error. Third, send the request again without `speed: "fast"`. Claude in Microsoft Foundry differs in the last step: the deployment determines the speed there, so the retry is sent to a deployment of the standard model. The fallback causes a prompt cache miss.